**Q: My understanding is that the raw records of the single-agent-loop-kit as-tool example run were left untouched and only the write-up was trimmed. Correct?**

Correct. One edit was made after the as-tool run of the support-desk example in anthropics/single-agent-loop-kit: the measured results and the findings drawn from them were removed from the write-up and from `plan/PLAN.md`. The results, traces, `run.json` files and diff are as the run left them, so the comparison commands still print the results from those records. There was also a regrade. On 2026-10-09 all 84 scored rows were regraded from their traces with the grader as it stood that day, which is stricter about extra writes than the one the run used. Every grade came out the same.